**`BetaRunnableTool` in Java: derived name, schema and strictness**

`BetaRunnableTool` lets the Claude Java SDK work out most of a tool's definition from its input class. For the tool runner (beta), which executes tools Claude calls, the SDK derives the JSON schema, the parsing of Claude's input, and the tool name, which is the class name in snake case. It also marks the tool with `strict: true`, enabling strict tool use. The class below yields a tool called `get_weather`.

```java
@JsonClassDescription("Get the current weather in a given location")
static class GetWeather {
    @JsonPropertyDescription("The city and state, e.g. San Francisco, CA")
    public String location;
}
```